An automated code-review agent already lets the API trim its history once it grows large. Its developer now adds a "summarize now" button and wants to keep the automatic trimming on as a safety net.

These mechanisms on the Claude API don't share a request. The button uses on-demand compaction (beta header `compact-2026-09-04`), triggered by this parameter:

```json
{
  "compaction": {"type": "summarize"}
}
```

The automatic trimming lives in `context_management`, which covers threshold compaction and context editing. A request can't include both `compaction` and `context_management`, so the button's request has to omit `context_management`.

A second limit affects the turns afterward. On-demand compaction returns a signed block that leads later `messages`, and threshold compaction (`compact_20260112`) can't run on any request carrying such a block. For those requests, the agent's own code decides when to compact again.